**Forum answer: "Same beta, same budget, but Opus 4.6 stopped thinking between tool calls"**

> My Claude API agent sends thinking type `"enabled"` with `budget_tokens` and the `interleaved-thinking-2025-05-14` beta. Claude Sonnet 4.6 thinks after each tool result. Claude Opus 4.6 accepts the request but doesn't. Is this a bug?

No, this is how the two models differ. Your setup is extended thinking, the fixed-budget mode, and in that mode Claude thinks between tool calls (called interleaving) only when the request carries that beta. The beta works on Claude Opus 4.5, Claude Haiku 4.5, Claude Sonnet 4.5, Claude Opus 4.1, Claude Opus 4, Claude Sonnet 4 and Claude Sonnet 4.6. Claude Opus 4.6 is missing from that list: the beta has no effect on it, and adaptive thinking is the only mode in which it interleaves.

You saw no error because Opus 4.6 still takes `"enabled"`. It belongs to a group of three, with Claude Sonnet 4.6 and Claude Mythos Preview, that accept both extended and adaptive thinking. Extended thinking is marked deprecated on Opus 4.6 and Sonnet 4.6.

I'd switch both of your models to adaptive thinking. Interleaving through the beta does work on Sonnet 4.6, but that use is deprecated too, with adaptive thinking as the replacement. Extended thinking as a whole is a deprecated setting meant for earlier models where adaptive thinking isn't available, and the migration path is adaptive thinking plus effort. Blocks, display, streaming and billing follow the same rules in both modes.

One more case to expect: a model that doesn't support extended thinking answers `"enabled"` with a 400 error. On such a model the beta does nothing, and adaptive thinking interleaves without it.